Dana leads engineering at a logistics company, and her team has a large codebase that nobody has had time to audit for security holes. She wants something that finds the problems, checks that they are real, and hands her developers a proposed fix.

Claude Security, a product from Anthropic, covers those three steps. It scans a codebase with the model Claude Mythos 5.1, validates what it finds, and suggests patches. The patches are suggestions: Dana's team reviews each one and decides whether to approve it. Anthropic sums up the flow as going "from scan to fix."

Availability matters for her planning. Claude Security is in public beta, and it is offered for Claude Enterprise, so Dana first needs to confirm that her company is on that plan.